A postdoc reading through a binder design workflow wants to copy a ready-made command for her backbone generator, and she cannot find one with actual options. That is intentional. The binder-gauntlet step catalogue (`steps.md` in Anthropic's `anthropics/life-sciences` repository) writes its commands generically on purpose, and it states that "nothing here is a real flag of any tool". The exact invocation of each tool on her machine, or in her image, belongs in a file she fills in herself, `TOOLS.md`. With the repository cloned to `~/life-sciences`, she starts it from the supplied template in her working folder:

```bash
cp ~/life-sciences/binder-gauntlet/TOOLS.md.example TOOLS.md
```

She then records in `TOOLS.md` how each installed tool is called. The catalogue describes the shape of each step, meaning its inputs, command shape and outputs, and `TOOLS.md` supplies the real command line.